Uninstalling a plugin from the shell in Claude Code can be spelled two ways: `claude plugin uninstall`, or its alias `claude plugin remove`. The parent command also has a second spelling, since the plural `claude plugins` stands in for `claude plugin`. Neither alternative triggers an unknown-command error, unlike a nonexistent spelling such as `claude plugin add <source>`.